**The text-to-SQL prompt in the Claude Cookbook**

The `prompt` variable in the Claude Cookbook notebook "How to make SQL queries with Claude" is a Python f-string with three parts in a fixed order. It opens with the database schema, follows with the instruction to output only a SQL query without a code block, and ends with the user's question. The placeholders `{schema}` and `{query}` are filled in before the text goes to `claude-opus-5-5`.

```python
prompt = f"""Here is the schema for a database:
{schema}
Given this schema, can you output a SQL query to answer the following question? Only output the SQL query and nothing else. Do not wrap it in a code block.
Question: {query}
"""
```